# Whose credentials does a Claude Code terminal session use?

This guide is for administrators who route Claude Code in the terminal through a provider or gateway set on the **Connection** page of the Enterprise Admin Console. Find the case that matches the computer.

| Situation | Is the connection used? | What happens with credentials |
| - | - | - |
| The terminal uses the organization's gateway connection | Yes | The developer's own Claude login or API key isn't sent to the gateway |
| Claude Code can't use the gateway or base URL, and the computer sets a provider | No | The computer's provider and credentials apply, possibly the developer's own Claude login or API key |
| Claude Code can't use the gateway or base URL, and nothing sets a provider | No | Claude Code doesn't start, so no prompts reach the Anthropic API with the developer's login or key |
| In-app Workforce Identity or Entra ID sign-in on the `broker` flow, browser sign-in not allowed | Yes | The developer's own Google Cloud or Azure credentials sign model requests |
| The same flow after browser sign-in is allowed | Yes | Claude Code 2.1.345 and later signs developers in with the browser |

The second row carries a trap. Setting `ANTHROPIC_BASE_URL` on the computer to the gateway's address doesn't rule out the personal login or key in that case.

The last two rows concern in-app sign-in, where Claude Code itself signs developers in to the organization's cloud provider. It offers three kinds: Google, Workforce Identity, and Entra ID. The `broker` flow relies on the OS identity broker, which Claude Code in the terminal can't use. An organization on that flow that wants in-app sign-in in terminals has to allow browser sign-in and have developers on version 2.1.345 or later.